Whether a Zoom Phone user endpoint has a plain OAuth scope, one without an `:admin` or `:master` ending, depends on what the endpoint touches. A plain scope such as `phone:read:user` exists alongside the suffixed ones for profiles, profile settings, calling plans, shared access settings and customized outbound caller ID numbers. No plain scope is shown for listing phone users, batch operations or user policy, which have only `:admin` and `:master`. The split comes from the Users table in the granular scopes reference of the Zoom plugin in Anthropic's knowledge-work-plugins repository.